**Side by side, where do Claude Fable 5.2 and Claude Mythos 5.1 differ on the spec sheet?**

Among the headline specs, price is the line that changes. Claude Fable 5.2 costs $8 per million input tokens and $40 per million output tokens, while Claude Mythos 5.1 costs $10 and $50. That makes Fable 5.2 20% cheaper on both input and output.

The other compared values match: each model has a 1M-token context window, a 128K-token maximum output, adaptive thinking that is always on (the model decides how much to think, steered by effort), a default effort of `high` on the Claude API, and a reliable knowledge cutoff of June 2026. Claude Mythos 5.1 is also restricted to organizations verified through Anthropic's verification programs.